**Q: Claude's Small Business plugin drafted my overdue-invoice reminders and they look fine. Anything I should do before approving?**

Check them against something you already know. First, confirm one line against your books: pick a customer you know offhand and see whether the draft reminder matches your records. Second, scan the list for items that don't belong. If an invoice you know was settled appears as open, stop and sort out the mismatch before anything goes out. This habit applies to every skill in the Small Business plugin, not only invoice work: describe the job, let Claude pick the skill, and verify against a known fact before you approve.